**Connecting Claude Desktop to a bootstrap server when there is no MDM**

With no MDM (mobile device management) to push a profile, an administrator hands out a small JSON file instead. The file holds `bootstrapUrl`, which points at the organization's bootstrap server (its HTTPS endpoint for per-user configuration), and `bootstrapOidc` when a separate identity provider is involved. This method does not by itself hold a device to the server's settings, because users are able to edit or delete what they imported. Each user loads the file in Claude Desktop from **Developer → Configure Third-Party Inference… → Import configuration**.